**When timing matters in Enterprise Frontier Safeguards**

Three rules of Enterprise Frontier Safeguards (EFS), a beta feature, depend on when something happens. This passage describes them for workspaces on Claude Platform on AWS.

The first concerns the moment a request is sent. Transcripts go to your bucket for your team to read, and a request sent while the Compliance API is off might never have one. Turning the API on afterward does not guarantee a Transcript for those earlier requests. Confirm the **Compliance API** toggle at `platform.claude.com/data-controls/compliance` before sending anything, and keep it on. During setup, do this in another browser tab, because you stay on the Data retention page until you save.

The second is the gap between choosing a bucket and the choice taking effect. The **Sealed Safety Data storage** setting directs Sealed Safety Data (prompts, responses and model reasoning, encrypted in Anthropic's format so that your team can't read it, even in your own bucket). During the gap, that data might go to Anthropic-managed storage. A new workspace is not exempt, and neither is an organization with a Legacy Zero Data Retention arrangement. Watch for the first new object under `slab/` or `safeguards-data/slab/`, then count 10 minutes. If the first object arrives at 14:20, for instance, the workspace receives only test requests with no sensitive data until 14:30. New objects prove nothing about this change if another workspace already writes to the bucket, so in that case ask your Anthropic account team before sending real traffic.

The third runs during a bucket failure. Anthropic can't write to a bucket that has stopped working, and it deletes whatever it hasn't recovered about 1 day after that data was sent. The period is measured from the sending of the data, so tell your Anthropic account team as soon as you notice the failure.